**Skipping Anthropic's admin consent link**

An administrator can leave out Anthropic's admin consent link for Claude for Outlook entirely, and users still get no Microsoft permissions prompt, provided the add-in runs on an application the tenant registered and consented to itself. That consent comes from choosing "Grant admin consent" on the app's API permissions, once the delegated Microsoft Graph permissions `Mail.ReadWrite`, `Calendars.Read`, `User.Read`, and `offline_access` are in place. This is the setup in which the organization uses its own single-tenant Entra app.